**Worked example: one inventory MCP server, traced from two Claude APIs**

A warehouse team runs an MCP server that looks up stock levels. One application calls it through the Messages API's MCP connector. A new agent will call it through the Managed Agents MCP connector. The team wants the server's OpenTelemetry spans nested under the Claude API's spans in both cases.

*Is tracing offered for both callers?* It is. API tracing has the status Available for the Messages API and for Managed Agents, on every model, across the Claude API, Claude Platform on AWS, and Claude Models on Google Cloud (Anthropic managed).

*What does the server read?* The API places a W3C `traceparent` in `params._meta` of MCP requests. A shortened `tools/call` request looks like this:

```json
{
  "method": "tools/call",
  "params": {
    "_meta": { "traceparent": "<W3C traceparent value>" }
  }
}
```

For `tools/call`, that value identifies the MCP client span. The server starts its stock-lookup span with it as the parent, and the same handling serves both connectors.

*Will the value always be present?* The API sends it when the caller's request has a `traceparent` header, or when a telemetry destination (a configured OTLP endpoint) receives the request's spans. The team's organization has a destination receiving these spans, which meets the second condition.

*What differs between the callers?* Zero data retention (ZDR) eligibility does, because a span matches the feature that produced it. The applicable endpoint is `/v1/messages`, with restrictions for Covered Models. Claude Managed Agents isn't eligible for ZDR, so spans from the new agent aren't either.